**My understanding is that Code Review doesn't treat a typo fix the same as a giant refactor. Correct? And how long does a review take?**

Correct. Claude Code's Code Review, which sends AI agents to check pull requests (PRs) for bugs, scales its effort with the PR. A large or complex change gets more agents and a deeper read, while a trivial one gets a lightweight pass. As for time, Anthropic said in its March 2026 announcement that the average review takes around 20 minutes, based on its own testing.